`sre_incident_responder.ipynb` is an applied Claude Managed Agents cookbook that places Managed Agents on the on-call path. A pager alert starts a session, the agent investigates and opens a pull request, and then it pauses for human approval before merging. In working through the notebook, the reader wires up the alert webhook, attaches a Skill and custom tools, and reviews the full run in the Console.